A developer building a mobile view of Zoom to-do items sketches an edit button next to each remark and each responsible person. Before building it, she checks whether those smaller pieces can be edited in place.

In the Zoom Tasks API inventory kept by the partner-built Zoom plugin in Anthropic's knowledge-work-plugins repository, no such edit call is listed. Assignees, collaborators and comments are all nested under `/tasks/items/{taskId}`, and each group has only GET, POST and DELETE operations, which read, add and remove entries. The only update operation in the inventory acts on the task itself:

```
PATCH /tasks/items/{taskId}
```

That call, operation ID `updateTask`, updates task fields. Going by this inventory, her screens for assignees, collaborators and comments can offer view, add and remove controls, while the edit button belongs on the task.